Nadia's command-line assistant launches a local server process and restarts it if it dies. After a restart, ordinary requests work again, but the assistant no longer hears that files or tools have changed. She assumed that the server would remember what she had been listening for.

It does not. In the Model Context Protocol (MCP), version 2026-07-28, change notifications arrive through subscriptions that a client opens with `subscriptions/listen`. On the stdio transport, the server holds no subscription state across reconnections. If the connection is terminated and then re-established, the client MUST re-send `subscriptions/listen` to re-establish its subscriptions.

Nadia keeps each subscription's `notifications` filter on the client side. Once the stdio connection is back, her restart code sends a `subscriptions/listen` request for every saved filter, and the notifications resume.